`archived_at` is a read-only String on items of the Anthropic Terraform provider's `anthropic_federation_rules` data source. If it is set, the federation rule is archived and rejects token exchange. Archived rules are not part of the default results: the data source returns them only when its `include_archived` argument is true, and that argument defaults to false.